**Triage Sheet for Zoom OAuth Errors**

The zoom-oauth skill in the partner-built Zoom plugin (anthropics/knowledge-work-plugins) places error troubleshooting last in its quick start path for newcomers. That path begins with the preflight checks in RUNBOOK.md, then covers choosing among the four flows (S2S for backends, User for SaaS, Device for hardware without a browser, and Chatbot), understanding the token lifecycle, implementing the flow, fixing redirect URI issues and implementing token refresh. Refresh token rotation is flagged as a common pitfall, and mobile or SPA developers are sent to a PKCE example. The final step deals with codes in the 4700-4741 range, several of which are grouped here by where the fault lies.

**In the request**

- 4709, redirect URI mismatch, is the most common OAuth error according to the skill. `redirect_uri` has to equal the app configuration exactly, down to a trailing slash.
- 4705, grant type not supported, is resolved by sending `account_credentials`, `authorization_code`, `urn:ietf:params:oauth:grant-type:device_code` or `client_credentials`.
- 4700, token cannot be empty, calls for a valid token in the Authorization header.

**In the app or its credentials**

- 4702/4704, invalid client: verify the Client ID and Client Secret.
- 4706, Client ID or secret missing: supply them in the header or request params.
- 4717, app has been disabled: contact Zoom support.

**In a token issued earlier**

- 4711, refresh token invalid: the token's scopes do not match the client's scopes.
- 4735, owner of token does not exist: the user was removed from the account, so re-authorize.
- 4741, token has been revoked: switch to the most recent token from the latest authorization.